**Are there Claude Tag settings that `null` can't reset?**

*Q: I was told any setting on a Slack channel goes back to its inherited value if you send `null`. No exceptions?*

There are two. In the Claude Tag API (beta, Claude Enterprise organizations only), a request returns `400` if it clears either of these stored values:

- The reply mode, which sets how Claude takes part in a channel.
- An environment that is a restricted runner pool. Only some members may use such a pool, and an organization owner chooses it in claude.ai.

Updates are all-or-nothing, so a request rejected for one of these stores none of its other changes. Leave those two values out of any request that clears settings, and they keep their current values.